A wedding-venue business closes one Slack channel per finished event, and its developer is scripting the teardown. Deletion protection is already off, yet the API rejects the removal of a channel where planners were chatting with Claude yesterday.

The Claude Tag API, in beta for Claude Enterprise organizations only, won't remove a channel while Claude is on there, and it answers with the code `slack_channel_enabled`. Set `enabled = false` in the `settings` of the `anthropic_beta_claude_tag_slack_channel` resource, apply that change, and then destroy the resource. The removal erases the channel's sessions and memory for good.

One case skips this step. Under a restricted compliance configuration, such as zero data retention, the API removes the channel even with Claude on, and it refuses setting changes. There, leave `enabled` untouched.